**Advisor tool in Claude Code: when it is called**

The advisor tool is a deprecated Claude Code feature that lets Claude consult a second, typically stronger model during a task. Claude, running as a supported main model (Fable, Opus 4.6 or later, Sonnet 4.6 or later, Haiku 4.5, or Haiku 5.5), decides when to make the call. Consultations tend to happen before Claude commits to an approach, when an error keeps recurring, and before it declares a task done. These are tendencies and not fixed triggers, because the timing is model-driven rather than rule-based.